**Why the settings themselves are missing from the group list**

A script that lists RBAC Groups and expects to read each group's Claude Code managed settings from the result will not find them there. What it receives per group is an ID, a status, and the creation and update timestamps. This is the intended behavior of List RBAC Group Claude Code Managed Settings (`GET /v1/organizations/claude_code/managed_settings/rbac_groups`), which describes groups in summary form only. The endpoint is in beta as part of the Claude Code Managed Settings API and works for Claude Enterprise organizations alone.